**Minimum Claude Code version for charts?**

*On a Team plan, running v2.1.323. No `cc-plugin-easel`. A friend said v2.1.321 was enough.*

Your friend has the general minimum right, but Team is different. The built-in charts mod `cc-plugin-easel` requires Claude Code v2.1.321 or later, while Team and Enterprise require v2.1.326 or later. At v2.1.323 you are below the Team threshold, so move to v2.1.326 or newer.

After updating, run `/plugin` and search for `cc-plugin-easel`. Which tab to use also depends on the version: the **Built-in** tab from v2.1.333, and the **Installed** tab before that. Version isn't the only condition, since the mod also needs a claude.ai subscription sign-in and macOS or Linux outside WSL.